`ThinkingConfigAdaptive.Display` governs whether thinking text is returned in an adaptive-thinking response from the Anthropic C# SDK. Its default is omitted, meaning empty thinking text, on Claude Fable 5/5.1/5.2, Mythos 5/5.1/5.2, Opus 4.7+ and Sonnet 5+. The value `Display.Summarized` opts in to visible text, as in this request to Claude Opus 5.6:

```csharp
var response = await client.Messages.Create(new MessageCreateParams
{
    Model = "claude-opus-5-6",
    MaxTokens = 16000,
    Thinking = new ThinkingConfigAdaptive { Display = Display.Summarized },
    Messages = [new UserMessageParam { Content = "Solve: 27 * 453" }],
});
```